**Q: I'm new to Anthropic's anthropics/commerce-agents repo. If my agent needs a second model call for some side task, what are my options?**

You have one. In the reference commerce agents of anthropics/commerce-agents, a second model call takes a single shape: a `DelegateExtension`, defined in `commerce_common/delegation.py`. The `commerce_common/` path is short for `commerce-common/commerce_common/` in the repo.

This fits the rest of the design, in which one model owns the conversation and there is no router, classifier, or hand-off. A delegate is a side call that receives a brief and returns one validated result. The built-in example is `run_analysis` on `MerchantAgent`. If you want another second call, write it as a `DelegateExtension` too.